Mid-conversation tool changes is a beta for the Claude API that Anthropic announced in its Claude changelog on July 24, 2026. The entry, titled "Add or remove tools mid-conversation and keep your cache", describes a feature that lets developers change a conversation's tool list from one turn to the next. Tools can be added or taken away between turns, and the prompt cache is not lost when that happens.